**Q: I installed the Claude GitHub App to set up Code Review, but my repos aren't listed in the admin panel. Is there a Claude setting that grants access to them?**

Repository access is managed on GitHub's side, so start there. Code Review for Claude Code (Team and Enterprise plans) depends on the Claude GitHub App having access to the repositories you want reviewed.

Open your GitHub organization's settings, find the Claude GitHub App under **Installed GitHub Apps**, and check whether it has access to all repositories or only selected ones. Confirm that the repositories you expect to see are covered. If access looks right and they still don't appear, the next steps include disconnecting and reconnecting GitHub in your Claude connectors and contacting Anthropic's Support team.